**We've rolled Claude Code out to our engineers, and my manager wants a dashboard of how it's being used. I heard the Claude API can give us daily numbers for that. Is that right?**

Yes. The Claude API's beta organization Usage Report includes an endpoint named Get Claude Code Usage Report, which retrieves daily aggregated usage metrics for Claude Code users. The request is:

```
GET /v1/organizations/usage_report/claude_code
```

According to Anthropic's API reference, the endpoint enables organizations to analyze developer productivity and build custom dashboards, which matches what your manager asked for. The metrics are aggregated by day. Take care to use the path ending in `claude_code`, because the neighboring Usage Report endpoint, `GET /v1/organizations/usage_report/messages`, reports on Messages API usage instead.